Because SDK and API names can change from one version to another, a team shipping a Zoom Meeting SDK app in React Native should check the names it uses against the docs or raw-docs ahead of release. That warning comes from the Meeting SDK React Native 5-Minute Preflight Runbook in the Zoom plugin for Claude. The runbook calls itself an operational convention, recommended but not a required skill file, and names `SKILL.md` as the file where the skill begins.